Intake teams at plaintiff law firms need to know right away which incoming cases they can help with. One platform meets that need by transcribing every call that reaches a firm's call center and giving it a score. Potential clients can also be answered, prioritized, and signed automatically by its voice agents. Anthropic's customer case study describes these intake features as part of Eve Legal, a platform built on Claude.